An engineer at a logistics company maintains one Claude Code plugin used across several repositories. The warehouse repository should allow three retries and use lenient checks, while another should be stricter. He wonders where such values can live so that every part of the plugin can see them.

The plugin-settings skill in Anthropic's plugin-dev toolkit (repository anthropics/claude-plugins-official) says a plugin can store user-configurable settings and state in `.claude/plugin-name.local.md` in the project root. Because the file sits inside the project directory, the configuration is per project. The plugin's hooks, commands and agents read it.

For a plugin called my-plugin, the skill's example file is `.claude/my-plugin.local.md`:

```markdown
---
enabled: true
strict_mode: false
max_retries: 3
notification_level: info
coordinator_session: team-leader
---

# Plugin Configuration

This plugin is configured for standard validation mode.
Contact @team-lead with questions.
```

The stricter repository keeps its own copy with different values.